Andre, a platform developer, wants to rotate an API key and switch on a Claude feature for the whole company. His manager keeps raising admin permission areas on his custom role to "Can manage," one after another, and neither control shows up.

None of those areas will help. On Claude Enterprise plans, custom role admin permissions, which open areas such as billing, identity, or privacy, leave several things out. They don't cover API key management, workspace settings, or Claude Console administration. Compliance API settings and security-key administration are also excluded. The choice of which capabilities are enabled at the organization level is governed separately as well.

These stay with Owners and Primary Owners, so Andre should send both requests to one of them, and his manager can undo the extra grants.